A `[DEFAULT]` marker in the configuration of Anthropic's `product-legal` plugin (claude-for-legal repository) shows a setting the user was not asked about, such as marketing claims posture, risk calibration or launch review framework. To redo one part, the user runs `/product-legal:cold-start-interview --redo <section>`; to go through the whole interview, `/product-legal:cold-start-interview --full`. These markers come from the quick start path of the cold-start-interview skill, on which Claude is told to ask only about product area and Part 0, the opening questions on role, practice setting and integrations.